Stale API knowledge often causes production issues, according to a company that says it reviews millions of PRs (pull requests) a week. That company is CodeRabbit. It said developers building agents hit "fewer review-time surprises" when Claude is kept current as SDKs (software development kits) change, and it credited this to the Claude API skill, the Anthropic skill named claude-api that CodeRabbit bundles.